**Okay, I've got the Migration to AWS plugin. How do I kick it off? Is there something specific I should type?**

Point the plugin at a project that contains Terraform files (`.tf`), then describe what you want. The listing for Migration to AWS in the Claude plugin marketplace on claude.com suggests prompts like these:

- "Migrate my GCP infrastructure to AWS"
- "Move off Google Cloud"
- "Migrate Cloud SQL to RDS"
- "Migrate GKE to EKS"
- "Estimate the cost of moving our Google Cloud setup to AWS"

GCP stands for Google Cloud Platform. The examples range from a whole-infrastructure move to a single service to a cost estimate.